**Staging runs on Google Cloud and production on Bedrock. Do I keep two copies of each agent for self-hosted Claude Managed Agents, one per model naming scheme?**

One copy is enough, provided both providers serve the model that the agent uses. An agent definition always names its model by the Claude API ID, for example `claude-opus-5-6`. Each server then translates that ID for the provider configured in its own `inference.provider` setting, `vertex` in staging and `bedrock` in production, so the definition needs no edits.

Watch for very recent models. If an agent names a model that is newer than a server's release, you might have to add that model to the server's settings first. Some tools and agent settings also depend on the provider, so compare feature support for both.